Kubernetes objects created under the `cma-onprem` name can keep it upgrade after upgrade. That name was used by self-hosted Claude Managed Agents up to and including release 0.15.0, and later releases use `cma-server` in its place. A deployment first installed on one of those early releases preserves its object names by having `earlierNames: true` in the server values file. Neither the `cma-server-image` image nor the `cma-server` namespace is changed by that line.